**New to Claude Code here. If I turn on sandboxing, is my project folder safe from being deleted?**

Your project folder isn't safe from deletion just because the sandbox is on. Sandboxing in Claude Code has the operating system restrict the paths that Bash commands are able to write to. That limit works independently of the critical-path check, which is the inspection Claude Code runs on `rm` and `rmdir` commands that target directories such as the root or your home directory. A command that slips past the check still faces the sandbox's limits.

Those limits don't shield the working directory, though. A sandboxed command can still delete the directory you're working in.